**Slicing off the tail of a chat can cut a tool call in half**

A Python legal-drafting helper saves space by rebuilding its message list as the `compaction` block plus the last three messages whenever threshold compaction (Claude API beta, `compact-2026-01-12`) summarizes. It also uses async tools for citation checks.

Two checks come first at each compaction. One is whether a call was still running at the block, meaning its latest `tool_result` before the block has `status: "running"`. The other is whether one of the last three messages has a `tool_result` block for a call from before them. In either case the calls need the original messages, so the helper keeps its list, appends the response, and continues the request. It detects compaction by finding the block, not by `stop_reason`:

```python
compacted = any(b.type == "compaction" for b in response.content)
# calls_need_history: the app's own result of the two checks
if compacted and calls_need_history:
    messages.append({"role": "assistant", "content": response.content})
```